**New to this. I'm embedding Zoom Virtual Agent in a mobile WebView, and my understanding is that I should hold off on hooking up my native code until the SDK says it's ready. Is that what Zoom's samples do?**

Yes. The event to wait for is `zoomCampaignSdk:ready`. According to the samples validation in the virtual-agent skill of the partner-built Zoom plugin for Claude, Zoom's Android and iOS sample repositories (zoom/virtual-assistant-android-sample and zoom/virtual-assistant-iOS-sample) gate native bridge registration on that event. The native bridge is the link between the JavaScript running in the WebView and the app's native code. The order is therefore fixed: the `zoomCampaignSdk:ready` event fires first, and the bridge is registered afterward. The skill lists this among the patterns that the samples confirm.